**Inputs to `data_controls.update` for EFS on Google Cloud**

`data_controls.update` in the Python SDK saves storage settings for Enterprise Frontier Safeguards (EFS, in beta) on Claude models on Google Cloud. Its first argument is the number of the project that calls Claude. Each region's bucket name and project number come from Terraform's output. Key IDs are listed per region in `cmek`, the customer-managed encryption key settings, which you leave out if you didn't create a key.

```python
client = anthropic.Anthropic()

client.beta.organization.providers.google.projects.data_controls.update(
    "123456789012",  # project that calls Claude
    cmek={
        "type": "enabled",
        "external_key_ids": {"us": "ekey_011CZkZFr7KpXc4nMgSvQh3w"},
    },
    storage={
        "type": "enabled",
        "buckets": {
            "us": {
                "project_number": "BUCKET_PROJECT_NUMBER",
                "bucket_name": "YOUR_BUCKET_US",
            },
        },
    },
)
```